**Retrospective: a prompt-caching forecast on the Claude API that missed**

*Background.* This illustrative case concerns a ticket-summarizing service. Each request carried a short fixed system prompt followed by one long support ticket. The forecast promised a large cut from prompt caching, and the measured saving after the change was minor.

*Error 1: all uncached input was treated as cacheable.* The analyst took the whole of `uncached_input_tokens` as the target. Most of those tokens were ticket text, different in every request. Such payload never caches; a prefix can be built only from input that is shared between requests and identical byte for byte. Reading the code alongside the measurement would have isolated the system prompt as the only candidate, and the honest ceiling was small.

*Error 2: the rate was borrowed.* A cache-read rate remembered from another model went into the arithmetic. That rate is a fraction of the base input price, and the fraction varies by model. The stable-prefix spend should have been repriced at the rate the Pricing page lists for the model the service actually ran.

*Error 3: no outside bound was applied.* Anthropic publishes a range for agent loops, a several-fold cost reduction at high cache hit rates, with current figures on the Cost Optimization page. The forecast was never compared against it.

*Error 4: the forecast was announced as an outcome.* It was a planning number. Only the validation measurement, taken after this single change on the service's own traffic, could be called the result.

*Follow-up.* Caching stayed on, and later estimates began with a code profile.